Consensus, a Claude marketplace connector that links Claude to peer-reviewed scientific literature, can be used to find studies. Its listing names four kinds of questions for this use: scientific, medical, health, and social-science questions. The user asks the research question in plain language, and Consensus returns the studies that are most relevant to it.